From a terminal, a JSON schema for Claude's structured outputs can be written in YAML along with the rest of the request. The body lists the model, the token limit, the messages and the output format, and the schema's object still sets `additionalProperties: false`. The whole body is passed in a heredoc to the `ant` CLI's `ant messages create` command.

```bash
ant messages create <<'YAML'
model: claude-opus-5-6
max_tokens: 1024
messages:
  - role: user
    content: "Extract the email: John Smith (john@example.com)."
output_config:
  format:
    type: json_schema
    schema:
      type: object
      properties:
        email: {type: string}
      required: [email]
      additionalProperties: false
YAML
```